Pendo did not begin Novus, its product for detecting and fixing usability issues, on Claude. Chief AI Officer Zain Lakhani said the company started with a different provider and tried to build its own harness. It then noticed that nobody on its engineering team was using that provider for their own coding. That observation led Pendo to look at Claude Code, and afterwards it found Claude Managed Agents.